**The TypeScript Agent SDK seems to have two settings for running commands outside the sandbox. Which one does what?**

They differ in who makes the move. With `excludedCommands` (default `[]`), you list commands, and an entry that applies takes the call out of the sandbox automatically, with no model involvement. With `allowUnsandboxedCommands` (default `true`), the model may request unsandboxed execution by setting `dangerouslyDisableSandbox: true` in the tool input, and Claude Code evaluates permissions for that request.

```typescript
sandbox: {
  enabled: true,
  excludedCommands: ["docker *"],
  allowUnsandboxedCommands: true
}
```

Choose `excludedCommands` for commands you have decided in advance should bypass sandbox restrictions. Model-requested commands have full system access, and some of those requests skip your `canUseTool` permission handler, such as ones approved by an allow rule like `Bash(curl *)`.